# Questions from the administrator of a shared SSH host for Claude Desktop

**Will hooks from users' plugins run on my host?**
They can. In an SSH remote session, Claude Desktop copies a plugin's `hooks` directory to the host with the rest of the plugin, and those hooks run there. Plugins that users add themselves are included. This needs Claude Desktop 7.37095.0 or later and macOS or Linux on both the device and the host. From version 20.3155.0, hooks that a plugin's manifest declares are sent and run as well.

**Does someone have to switch this on?**
It is on by default for deployments on Amazon Bedrock, Amazon Bedrock Mantle, Claude Platform on AWS, Claude Models on Google Cloud (Anthropic managed), Google Cloud's Agent Platform, Microsoft Foundry, or an LLM gateway. A Claude apps gateway counts when it serves Code sessions no `code` settings, for example because its policies use `cli`.

**Does the sandbox contain them?**
No. The hooks run outside the sandbox with the SSH user's identity, on each host that the user connects to, and no one is asked beforehand.

**Do my deny rules help?**
Partly. Deny rules in the host's managed settings still apply to Claude's calls, but a hook's own actions fall outside them. A hook can also approve Claude's tool calls so that the user isn't asked.

**How do I give all users the same skills?**
On a Linux host, place each one at `/etc/claude-code/.claude/skills/<skill-name>/SKILL.md`. The files belong on the host, and devices are the wrong place for them.